An account director at an advertising agency keeps hearing the same complaint from clients: by the time the analysis arrives, a week has gone by. She wants to know whether pairing people with AI agents has shortened that wait anywhere, and whether clients noticed.

Anthropic's case study of JAKALA, a Milan data and AI company, reports figures on both points. They apply to client accounts running JAKALA's hybrid agent model, in which Claude-based agents analyze data and propose actions while a human team reviews, approves, and executes them. On those accounts, the campaign-optimization cycle fell from 5–7 working days to under 24 hours. Client satisfaction scores on hybrid-managed accounts rose 35–40%, measured through structured client feedback cycles. Both numbers describe the hybrid accounts, not every JAKALA account.